**When conversation is what fills the context**

If most of an agent's context window is taken up by dialogue, dropping old tool output does not address the main source of growth. The history itself has to be compressed, and in the Claude API the feature to try first for that is compaction, which replaces a run of earlier turns with a summary. The risk is loss of exact detail: particular figures can vanish in the summarizing, so check whether the numbers the agent needs are still present afterward. The Claude Cookbook lists this pairing as one to confirm by experiment.